**The life of a script in Claude Managed Agents async tools**

Scripts carry every tool call in a Claude Managed Agents session that has async tools enabled (beta, on select models). Following one script from start to finish explains most of the feature.

**Creation.** The agent in such a session has no direct way to call its tools. To use one, it writes a short script, which Anthropic's servers execute.

**Running.** The script makes the call and waits for the result in the agent's place. Suppose an app asks for a search index to be rebuilt, and the tool needs minutes. While the script waits, the app can send a second message and receive an answer.

**Output.** When the tool finishes, the result is delivered to the script that called it. The script then gives output, the agent reads that output, and the agent answers the app. The path always runs from tool to script to agent.

**Waking the agent.** A waiting agent resumes when a script produces output, when a script ends, or when a message comes in. Two of those three triggers come from scripts. Once awake, the agent may respond, start additional scripts, or wait once more.

**Closing.** A script is described as *open* until it closes in one of two ways:

- The server ends it.
- Its code has completed and none of its calls is open, where an open call is one that lacks a result.

The second way has two parts, and both must hold. A script whose last line has run is still open if the index rebuild that it started has not returned a result.